Priya hands Claude long refactoring jobs and sketches on paper beside the screen. She wants to tell by ear whether Claude finished, failed, or needs her answer.

A Claude Code mod can define short sounds, called cues, under `sound.cues` in `$.theme.set`. They work in the Desktop app's Code tab on v2.1.329 or later, once the speaker button is on. The app plays each cue itself:

- `cues.send`: the user sends a message
- `cues.tool`: Claude starts a tool call
- `cues.compact`: the conversation is compacted
- `cues.done`: Claude finishes a turn, unless the user stopped it or queued another message
- `cues.ask`: a permission prompt or a question appears
- `cues.error`: a turn ends in an error
- `cues.click`: the user clicks background that no message, control, or panel covers

Priya needs `done`, `error`, and `ask`. She should keep the window focused, because otherwise only `cues.done` can play.